**Version ranges are prohibited in the MCP Registry**

A version range is a string that refers to several versions instead of one. The MCP Registry (in preview) prohibits version strings that appear to be ranges for Model Context Protocol (MCP) servers, as an error prevention mechanism. Prohibited examples are:

- `^1.2.3` and `~1.2.3`
- `>=1.2.3`, `<=1.2.3`, `>1.2.3` and `<1.2.3`
- `1.x` and `1.2.*`
- `1 - 2` and `1.2 || 1.3`